After connecting or disconnecting an MCP (Model Context Protocol) connector, a user of the privacy-legal plugin from anthropics/claude-for-legal can have the change picked up without repeating the whole setup. Document storage, Slack and scheduled-tasks are checked again for availability, and the result goes under the `## Available integrations` heading of `~/.claude/plugins/config/claude-for-legal/privacy-legal/CLAUDE.md`. No new interview takes place. The command for this is:

```
/privacy-legal:cold-start-interview --check-integrations
```